After logging in through the `ant` CLI with `ant auth login`, a developer holds an access token and needs to know where an HTTP request to the Claude API should carry it. The API takes this kind of credential as a bearer token, so it belongs in the header named `Authorization`. In `curl`, with `<token>` replaced by the real value, the option looks like this:

```bash
-H "Authorization: Bearer <token>"
```